**Briefing: scenario and sensitivity layout in a dcf-model workbook**

The dcf-model skill in Anthropic's anthropics/financial-services repository prescribes how Claude arranges scenarios and sensitivity analysis in the Excel DCF model it produces.

*Scenario blocks.* Assumptions sit in three separate blocks for the Bear Case, Base Case and Bull Case. Every block opens with a merged section header and holds the full set of DCF assumptions across the projection years. Directly under the title, a column header row of years such as FY2025E and FY2026E is mandatory, since users could not otherwise tell which value belongs to which year.

*Choosing a scenario.* A case selector cell, for example B6, holds 1 for Bear, 2 for Base or 3 for Bull. A consolidation column of INDEX or OFFSET formulas pulls from the chosen block, and projection formulas point at that column:

```
=INDEX(B10:D10, 1, $B$6)
```

Nested IF statements scattered through the model are rejected, because the consolidation column centralizes the logic and is easier to audit.

*Sensitivity tables.* Three tables go at the bottom of the DCF sheet: WACC vs Terminal Growth, Revenue Growth vs EBIT Margin, and Beta vs Risk-Free Rate. WACC is the weighted average cost of capital used as the discount rate. The tables are simple 2D grids and do not use Excel's "Data Table" feature. Each cell carries a formula that fully recalculates the DCF for its pair of assumptions, and all 75 cells are to be filled programmatically with openpyxl.